Five things appear together on one compact dashboard for a vouch project: how far the current run has progressed, the breakdown by phase, the last N runs, the balance of the budget and the most recent adversary survival rate. It can be consulted while a run is under way or once it has ended. The Vouch plugin in the Claude marketplace prints it through `vouch-status`.